`agent/custom_scripts/listeners/finance-email-tracker.ts` is the example listener file in the UI State and Components Specification of the email-agent demo (anthropics/claude-agent-sdk-demos). It has two exports. `config`, typed as `ListenerConfig`, describes the listener and its event. `handler` is an async TypeScript function that takes an `Email` and a `ListenerContext` and returns `Promise<ListenerResult>`. The four types come from `'../types'`.

```typescript
import { ListenerConfig, ListenerContext, ListenerResult, Email } from '../types';

export const config: ListenerConfig = { /* id, name, description, enabled, event */ };

export async function handler(
  email: Email,
  context: ListenerContext
): Promise<ListenerResult> {
  // ...
}
```